**Am I remembering right that Anthropic's clinical-trial-protocol skill gives the Principal Investigator 24 hours to tell the sponsor about a serious adverse event? And what else is the PI on the hook for?**

Yes. Under the skill's Section 10.5 guidance, the Principal Investigator (PI) reports serious adverse events (SAEs) to the sponsor within 24 hours and to the institutional review board (IRB) per its timeline. The PI also conducts the study per protocol and ensures compliance with 21 CFR 50, 56, 312/812 and ICH-GCP. Other duties are IRB submissions and approvals, informed consent, participant safety and adverse event management, data accuracy, and staff supervision and training. The PI accounts for study supplies, reports protocol deviations and stays available for FDA inspections.